**Every run hits the cap. Should I just raise it?**

Been running Outcomes in Claude Managed Agents for a week. Each session burns through all its iterations, and the grader complains about the same sort of thing every time. I figure it needs more rounds, so `max_iterations` goes to 20?

That pattern points to a different problem. When every run of an Outcome (a Managed Agents beta feature) reaches the `max_iterations` cap with the grader finding the same kind of issue, the writer agent can't act on the feedback. You are paying for iterations that don't converge.

Look at what the grader sends back, since its explanation is the writer's only signal. The rubric in your `user.define_outcome` event can mandate the format: a one-line scoreboard, then one bullet per failure saying what's wrong and what to do.